An experienced accountant who spends month-end chasing mismatched records worries that an AI tool would make decisions without her. She wants to see how a large firm divided the work. At Morgan Stanley, the agent built with Anthropic on Claude Sonnet 4.6 was in production as of December 18, 2026, and Anthropic described its role this way. The agent builds on the expertise of controllers, the finance staff who find out why records don't match. It helps them investigate those differences, known as breaks, and it suggests actions for their review. The purpose is to let controllers spend more time on analysis, judgment, and strategic decisions.